# The Claude web search tool: what it does and when Claude uses it

A language model's knowledge stops at its training cutoff. The web search tool on Claude Platform extends Claude past that point by giving it direct access to real-time web content. Answers built on search results come back with citations to the sources Claude drew from.

Once the tool is part of a Messages API request, the work is split between the model and the API. Claude reads the prompt and decides whether a search is needed. The API carries out each search and hands the results back to Claude. That exchange can happen several times within one request, and Claude closes its turn with a final response that cites its sources.

Having the tool available does not mean every prompt triggers a search. Claude searches when the request depends on information that is current, that changes, or that lies outside its training data:

- recent events, news or announcements
- current prices, rates, scores or statistics
- details about particular organizations, people or products that might have changed
- an explicit instruction to search or to look something up

Claude answers directly when stable knowledge is enough:

- established facts, math, science fundamentals or coding concepts
- creative writing or brainstorming
- analysis of material already present in the conversation
- greetings and other conversational turns

A question about today's exchange rate belongs to the first group, because rates are current data. A request to explain recursion belongs to the second, because it is a coding concept. A request to analyze a report that the user pasted into the conversation also belongs to the second group.